A small game studio wants Claude to execute level-balancing scripts. The lead developer has started wiring up a locked-down virtual machine so a buggy script can't wreck anything around it. The code execution tool on the Claude API already runs code in a sandboxed container with defined boundaries.

Each container is fully isolated from the host system and from other containers. File access is limited to the workspace directory only. Separately, containers are scoped to the workspace of the API request, in the same way as the Files API, which is the API used to retrieve generated files.

The studio can drop its home-made machine and add the tool to the request's `tools` list. It takes no additional parameters:

```json
{
  "type": "code_execution_20250825",
  "name": "code_execution"
}
```

`type` selects the tool version, and `name` must be `code_execution`.